**Simplest way to block until a Claude batch is done (Ruby)**

*Hi! Total beginner question. My nightly Ruby job submits a Message Batch to the Claude API, and the next step needs the answers. How do I make the script pause until they're ready?*

Poll the batch: fetch it repeatedly with `retrieve` and check its `processing_status` until that value is `:ended`. One line does it, checking once a minute:

```ruby
sleep 60 until client.messages.batches.retrieve(batch.id).processing_status == :ended
```

Two details matter here. The status is a Symbol, so comparing with the string `"ended"` never matches and the loop would never stop. Also, a batch can take up to 24 hours, so store `batch.id` before you start waiting. Once the loop exits, read the answers with `client.messages.batches.results_streaming(batch.id)`.